**Q: I've got a Go service and want to submit a message batch, then look it up again later. I keep typing `client.Batches` and finding nothing. Where do batches live?**

In the Anthropic Go SDK, batches are nested under messages, at `client.Messages.Batches`. Two methods cover your case. `New` creates the batch with POST /v1/messages/batches and takes an `anthropic.MessageBatchNewParams`. `Get` retrieves a batch with GET /v1/messages/batches/{message_batch_id}, and it takes the batch ID as a string followed by an `anthropic.MessageBatchGetParams`.

Both return `(*anthropic.MessageBatch, error)`, so the same type describes a batch at creation and at lookup.

```go
// params is an anthropic.MessageBatchNewParams
created, err := client.Messages.Batches.New(ctx, params)

// query is an anthropic.MessageBatchGetParams
fetched, err := client.Messages.Batches.Get(ctx, messageBatchID, query)
```